**Q: I assume the Chariot plugin for Claude has actual tools for changing custom properties and policies, and doesn't just display them. True?**

True. Chariot, the Claude marketplace plugin for nonprofit gift processing, lists tools that create, assign, add and delete. For properties it has `create_property`, `assign_property` and `delete_property`. Three tools deal with enum options: `create_enum_option`, `bulk_create_enum_options` and `delete_enum_option`. On the policy side, the listing shows `add_policy_section`, `add_policy_clause` and `delete_policy`. Chariot's listing describes custom properties and policies as what automates a nonprofit's donation pipeline.